When a request to archive a federation issuer (a registered external OIDC identity provider) in the Claude API comes back with HTTP 403, the field to inspect in the response body is `error.details.error_code`. Apart from the general HTTP errors common to all methods, the code listed for the Archive Federation Issuer endpoint is `sandbox_egress_restricted`, which is paired with that 403 status.